**Server author question: a resource changes right as a client subscribes. Can I fire off the update immediately and acknowledge the subscription a moment later?**

No, the acknowledgment has to go first. The Model Context Protocol (MCP) 2026-07-28 specification sets two requirements for a `subscriptions/listen` subscription:

1. `notifications/subscriptions/acknowledged` MUST be the first message the server sends that carries the subscription's ID in `io.modelcontextprotocol/subscriptionId`.
2. The server MUST NOT send any notification on the subscription before acknowledging it.

In your case, send the acknowledgment and then `notifications/resources/updated`. On the stdio transport, where all subscriptions share one channel, the ordering applies per subscription ID, so messages for other subscriptions may still come ahead of this acknowledgment.